A summary of each cause of lost `thinking` blocks, the change applied for that cause, and the before and after counts is what a developer receives at the end of a preserved thinking check in Claude Code. Preserved thinking is the Claude API rule that invalidates a block when the history ahead of it is edited. That summary is the Report step, which follows Scope, Find, Measure, and Fix in the `claude-api` skill's five-step `/claude-api preserved-thinking-migration` subcommand.